A prompt tried in the Playground of the Claude Console will not show up as an `anthropic_access` event if someone at Anthropic views it. The same holds for content from Claude for Work and from Claude for Enterprise (claude.ai seats). The consumer plans, namely Claude Free, Pro, Max and Ultra, are not eligible at all. Each of these surfaces lies outside Access Transparency, the Claude Platform feature that reports human access by Anthropic personnel through the Compliance API.